**Q: GitHub connector: required for a brand skill in Claude Cowork?**

No, it's optional. When you build a brand skill such as /on-brand in Claude Cowork, you add a connector for each tool you want Claude to use. Figma supplies published variables, type styles and components, and Notion supplies the guidelines and voice doc. GitHub is the optional addition. Connecting it lets Claude read your design-tokens package, so the skill stays in sync with what actually ships. If your team keeps its tokens in a GitHub package, that sync is the reason to add it. You can build the skill without it.